Speko's plugin for Claude groups its evaluation tools for voice agents under the `agents.evals` prefix. The Claude marketplace listing for Speko includes these tool names:

```
agents.evals.create
agents.evals.update
agents.evals.delete
agents.evals.list
agents.evals.generate
agents.evals.run
agents.evals.runs.list
agents.evals.runs.suggest_fix
agents.evals.suggest_prompt_fix
agents.evals.trends.get
agents.evals.character.set
```

They sit beside the plugin's other agent tools, such as `agents.create` and `agents.deploy`, in the same list of tools for the Speko voice AI platform.